To give Claude a tool in the middle of a Claude API conversation, take the complete `tools` entry (name, description, `input_schema`) and place it under `definition` in the object `{"type": "tool_definition", "definition": {...}}`. That object becomes the `tool` value of a block carried by a new `role: "system"` message at the end of the history, and the block's name is `tool_addition`. Taking a tool away works by reference, through a `tool_removal` block in its own appended system message. The beta header that allows definitions by value is `inline-tools-2026-09-15`.